After a dental-lab company moved its case-tracking tool server to a new cluster, its Claude agent lost access to the tools. The proxy of its MCP tunnel, a Claude Platform research-preview feature, now logs `IP validation failed: <ip> is not a private address`.

The message says the upstream MCP server's hostname resolved outside the RFC1918 private ranges: `10.0.0.0/8`, `172.16.0.0/12` and `192.168.0.0/16`. By default the proxy dials only those ranges, as protection against SSRF, and that hop supports IPv4 only. Some managed Kubernetes distributions allocate the Service CIDR elsewhere, which can explain the error after a move.

If the address is legitimate, the developer adds the narrowest CIDR covering it to `upstream.allowed_ips`. That setting replaces the RFC1918 default, so the private ranges other upstream servers use must be listed too. Outside local testing, `0.0.0.0/0` should be avoided because it turns SSRF protection off entirely.